To help Claude judge whether a stored memory is recent or outdated, Claude Code began putting last-modified timestamps on memory files in version 2.1.75, released March 13, 2026. Users who wanted auto-memory stored in a directory of their own choosing had gained that control a release earlier. Version 2.1.74, dated March 12, 2026, provided it through a setting named `autoMemoryDirectory`.